Brokers who sell dental practices want an Excel workbook valued with their own discounted cash flow (DCF) method. Their developer has uploaded that method already and is unsure whether a ready-made spreadsheet capability can share a request with it.

With Agent Skills on the Claude API, both go in one `skills` list. An Anthropic pre-built Skill uses `"type": "anthropic"` and a short ID, `xlsx` for Excel. An uploaded custom Skill uses `"type": "custom"` and its `skill_01...` ID. In Python:

```python
response = client.messages.create(
    model="claude-opus-5-6",
    max_tokens=4096,
    container={
        "skills": [
            {"type": "anthropic", "skill_id": "xlsx", "version": "latest"},
            {
                "type": "custom",
                "skill_id": "skill_01AbCdEfGhIjKlMnOpQrStUv",
                "version": "latest",
            },
        ]
    },
    messages=[{"role": "user", "content": "Build a DCF model for this practice"}],
    tools=[{"type": "code_execution_20250825", "name": "code_execution"}],
)
```

Here `client` is `anthropic.Anthropic()`. Both kinds of Skill need the code execution tool shown in `tools`.